So that a reader can tell precisely which tool call yielded a figure, an appendix row for raw financial data cannot stop at the bare label "S&P Capital IQ". It has to name the MCP function and list the main parameters, following the pattern `S&P Capital IQ — [function_name](identifier='[TICKER]', line_item='[item]', period_type='[type]', period='[Q# FY####]')`. The requirement applies to the Source & Derivation column of the earnings preview generated by the earnings-preview-single skill, part of the S&P Global plugin.